Halfway through making a volunteer sign-up tool, a community organizer realizes he likes describing big changes in plain sentences but prefers nudging small details by hand. He wonders whether asking an AI for help will leave him with output he cannot touch.

On Bubble, the no-code app development platform, he would not have to pick one way of working. The Claude customer case study on Bubble explains that its Claude-powered AI agent builds in Bubble's visual development language, the point-and-click system that Bubble offers to non-coders in place of source code. Because the agent's work is expressed in that language, users can move between AI chat and visual editing as they launch and scale applications. The organizer can request a feature in chat, adjust it visually, and go back to chat for the next request.